A developer of a hiking-trail conditions agent wants to read an earlier wording of the note about a washed-out bridge. Guessing at the URL, he starts from the note's own address and tries to append something like "history" to it.

In Claude Managed Agents (beta), the history lives one level up. Memory versions, the immutable snapshots taken per mutation, are nested under the memory store rather than under an individual memory. To narrow the list to one note, he filters it by `memory_id`, then fetches the version he wants:

```
GET /v1/memory_stores/{memory_store_id}/memory_versions?memory_id={memory_id}
GET /v1/memory_stores/{memory_store_id}/memory_versions/{version_id}
```

The second request is GetMemoryVersion. It returns the list fields plus the version's full `content`, which holds the old wording. Memory store requests take the header `anthropic-beta: agent-memory-2026-07-22` in place of `managed-agents-2026-04-01`, and sending the two together returns a 400.